The staging copy of a restaurant chain's ordering system answers only on a private address inside the office network. A developer wants an agent to place test orders against it and has been pasting responses into a chat by hand.

A self-hosted sandbox in Claude Managed Agents (beta) fits, since it suits agents that must reach internal services that aren't publicly routable. The developer runs a worker, a program that carries out tool calls, on a machine in that network. The agent's bash and file tools, plus any custom tools the worker serves, then run inside the network. MCP servers are handled differently: Anthropic connects to them, not the worker. Self-hosting also fits when an agent must run under an organization's own compliance and audit controls, because the tools run on hosts that you configure, log and audit.